**`credential_host_not_allowed` vs. `credential_host_restricted` in the Claude Tag API: same thing with two names?**

They differ in whether you can do anything about the block. Both are `400` errors in the Claude Tag API (beta, Claude Enterprise organizations only), and both point at a host in a credential's `allowed_hosts` or `auth.token_endpoint`.

`credential_host_not_allowed` means that no credential may reach the host. Anthropic's own hosts are an example. Dropping the host is the fix.

`credential_host_restricted` comes from your organization's own setup: a domain entry, which the message calls a network rule, blocks the host or holds requests to it for approval. Drop the host if you can do without it. If you need it, find the entry and change it, provided that lifting the block is safe wherever that entry's Bundle applies.